**Under 500 lines and 5,000 tokens**

Fewer than 500 lines and fewer than 5,000 tokens is the size that the Agent Skills specification recommends for a skill's main file, `SKILL.md`. That space is meant only for the core instructions needed each time the skill runs. A skill with a legitimate need for more material can still have it: the author places the detailed reference content in separate files, and the usual home for those files is `references/`, though similar directories also work.